Priya builds a chatbot that her company's recruiting team will use in Zoom Team Chat. She wants it to create a database record and greet people as soon as someone adds it to an account.

The moment she needs is the `bot_installed` event. The Team Chat webhook guide in the Zoom plugin, a partner-built plugin in Anthropic's knowledge-work-plugins repository, says Zoom fires this webhook (an HTTP POST to the bot's endpoint) when someone adds the bot to their account. Its payload carries `accountId`, `userId` and `timestamp`. The guide's use case is initializing bot state or sending a welcome message, both optional steps in its example, after which the handler returns status 200.

```javascript
async function handleBotInstalled(payload, res) {
  console.log('Bot installed for account:', payload.accountId);
  
  // Optional: Initialize database, send welcome message
  // await initializeBotForAccount(payload.accountId);
  
  return res.status(200).json({ success: true });
}
```